Shortening the typical Claude API task, and even its 90th-percentile time (p90), puts no bound on the slowest tasks at p99. Those need a separate group of levers: limits, retries and hedges. Measurement changes too. An enforced cutoff placed above the needs of healthy tasks seldom shifts the median (p50) or p90, which makes the worst case the measure for such a cutoff, known as a stop.